**A token that still works after its rule was shut off**

Suppose a deploy pipeline exchanged its external OIDC identity for an Anthropic OAuth access token, and an administrator archived the federation rule shortly afterward. The pipeline's token keeps working until its expiry, because anything minted before the archive stays valid. A fresh exchange through the same rule is no longer possible, as token exchange halts at once when the rule is archived. Both behaviors describe the Claude API's Archive Federation Rule endpoint, `POST /v1/organizations/federation_rules/{federation_rule_id}/archive`.